# Custom interactive tools built in a Claude conversation

Claude can build a working interactive tool, such as a tracker, an organizer or a goal system, directly inside a conversation. The person supplies two kinds of description: what they want to track, organize or build, and how the result should look and feel. Claude designs an app with those features and that character.

Claude Academy illustrates this with a personal-use example called "Build a custom bucket list." It takes about 15 minutes in Claude and turns a described goal system into a functioning tool. No files have to be uploaded and no external tools are required.

The output is a fully interactive application that can be browsed and clicked and that follows the person's design standards. In the bucket list example, the app that Claude produced included:

- category filtering across Wonder, Adventure, Craft and Achievement
- a toggle between a Browse view and a My List view
- experience cards that each show a timeframe and a relative cost
- a count of saved items that updates automatically
- curated experiences ranging from the Northern Lights to Japanese tea ceremonies

Clicking a card added it to the person's list.

Work can continue after the first version. In the same conversation, follow-up prompts can refine, expand or explore the app further. Claude's reply in the example closed by offering three such directions: adjusting the styling, adding more experiences, or changing how the categories work.